Ask Claude Code to help you build a streaming chat UI with the Claude API, and the relevant reference material becomes available on its own. The same thing happens when the project already imports an Anthropic SDK, such as `@anthropic-ai/sdk` in TypeScript. Nothing was installed beforehand, since the `claude-api` Agent Skill ships with Claude Code. To call it up yourself, type `/claude-api`.